New hires at a fintech startup follow a wiki checklist to set up the company's Claude Code plugins, and they regularly skip steps. The administrator who controls Claude Code's managed settings wants to take the add and install commands off the checklist.

That is the administrator's role in a company-wide rollout. In managed settings she uses three keys:

- `extraKnownMarketplaces` registers the company's plugin marketplace, its catalog of plugins.
- `enabledPlugins` turns the marketplace's plugins on for everyone.
- `autoUpdate`, set to `true` on the marketplace's `extraKnownMarketplaces` entry, enables background refresh.

People run the add and install commands themselves only when no administrator is involved. One checklist item remains, though: if the catalog sits in a private git repository, each person still needs read access with credentials already stored on their machine.